**Keywords and on-page elements in the content-creation skill**

The content-creation skill belongs to the marketing plugin in Anthropic's knowledge-work-plugins GitHub repository. It gives guidelines for drafting marketing content, and part of that guidance covers search engine optimization (SEO), starting with keyword choice.

Each piece of content gets one primary keyword and 2-3 secondary keywords. The primary keyword has five assigned places: the headline, the first paragraph, one subheading, the meta description and the URL slug. Secondary keywords have no fixed slots and are worked naturally into body copy and subheadings. The skill warns against overdoing either kind: "Do not keyword-stuff — write for humans first."

An on-page SEO checklist then turns the keyword plan into limits for individual page elements. Three elements must carry the primary keyword. The title tag stays under 60 characters. The meta description stays under 160 characters and should compel the click. The URL slug is short and descriptive.

Headings follow their own rules. A page has a single H1, its top-level heading, which matches or closely reflects the title tag. The lower-level H2 and H3 headings are descriptive and take secondary keywords where these fit naturally. Image alt text is also descriptive, and it includes a keyword only where one is relevant.

Links close the checklist. The skill recommends 2-3 internal links, meaning links to related content on the same site, and 1-2 external links that point to authoritative sources.